A platform engineer has blocked one download site for every command that her company's coding agent runs. A teammate wants to let a single build step reach a few extra hosts, and she wonders whether that one-off permission could reopen the blocked site.

In Anthropic Sandbox Runtime (srt), it cannot. A per-command network allow list, registered with `registerCommandNetworkLists`, never overrides a configured `network.deniedDomains` entry, and it is ignored entirely under `network.strictAllowlist`. The order of evaluation explains why: a `deniedDomains` match denies first, an `allowedDomains` match allows second, `strictAllowlist` denies third, and only then is the list registered for the connection's id consulted.

```typescript
SandboxManager.registerCommandNetworkLists(commandId, {
  allowedDomains: ['registry.example.org', '*.cdn.example.org:443'],
})
```

If `registry.example.org` is also in `network.deniedDomains`, the connection is denied. If `network.strictAllowlist` is on, neither entry has any effect.